Some ways of cutting Claude API spend, such as prompt caching and batch processing, leave output quality untouched, while one lever caps how intelligent the application can be. That lever waits until the others are done. A team with no eval cannot see whether a stronger model at reduced effort would cost less, so for that team it is also the change with the most risk. Only an eval-driven hillclimb, which tests each change and keeps or reverts it, justifies trying model and effort pairs early. The lever is model selection.